A falling signal-to-noise ratio in the context window makes it harder for Claude to stay focused on the task at hand, Anthropic says. The noise comes from material left over as work continues: files read for earlier tasks, outdated command outputs, and side conversations. Anthropic describes this buildup as something that happens over time when working with Claude Code, under the tip "Keep context fresh" in its CLAUDE.md guide of November 25, 2025.